"Likely cause and owning team" is what a Claude Cowork cloud cost anomaly prompt should request for each finding. Asking for it means every anomaly comes with where it came from and who to talk to about it. The source files in the working folder should also record who owns what, as a tag-to-team mapping does. With an owner on every anomaly, the report works as a to-do list rather than an FYI.